**Running analyses on your own machines with HIPAA compliance enabled**

Members of a HIPAA organization can run analysis code in a virtual machine on a Mac or Windows PC, or on a server or cluster through SSH, if an Owner allows it. Connecting by remote control isn't an option. Running code on these machines doesn't bring it under the organization's Business Associate Agreement (BAA), and protected health information (PHI) has to stay out. The product in question, Claude Science, is not HIPAA eligible.